Handing custom tool execution to the Claude Managed Agents session tool runner requires a local definition for each tool: the same name the agent uses, a description, a Zod input schema and an async function that returns the result. If the agent's tool is `{ type: "custom", name: "run_tests" }`, the local name is `run_tests` too. In TypeScript, `betaZodTool` builds that definition, with Zod imported from `zod/v4`.

```typescript
import { z } from "zod/v4";
import { betaZodTool } from "@anthropic-ai/sdk/helpers/beta/zod";

const runTests = betaZodTool({
  name: "run_tests",
  description: "Run the test suite",
  inputSchema: z.object({ test_path: z.string() }),
  run: async () => "All 42 tests passed.",
});
const runner = client.beta.sessions.events.toolRunner(session.id, { tools: [runTests], maxIdleMs: 0 });
```